Amara, a freelance designer, has an animation that is close to right. The headline font feels wrong, one color clashes with her client's palette, and a transition lands a beat too early. She would prefer to fix these small things directly and watch the changes as she makes them.

Stewdio, a plugin in the Claude marketplace, pairs Claude with a visual editor for this stage of the work. According to its listing, the editor offers precise control over colors, typography, layout, animation timing and more, and users can preview their work as they edit. Amara's font, color and timing problems all fall within the adjustments the listing names. In Stewdio's workflow she describes the piece to Claude first, then makes these refinements in the editor while checking the preview.